Anthropic's classification recipe, part of the Claude Cookbook at https://platform.claude.com/cookbook/capabilities-classification-guide, outlines techniques that can determine how accurate a Claude content moderation system is. The link between the two topics is direct: content moderation is a classification problem. A developer who has drafted a moderation prompt for the Claude API can therefore evaluate it with those same techniques.